Before connecting her Salesforce org, the owner of a small staffing agency has one worry. Years of client history live there, and she asks whether an assistant tidying her pipeline could wipe out a record by mistake.

On the Salesforce path of the `crm-autopilot` skill, part of Anthropic's small-business plugin, deleting is not possible. The skill reaches Salesforce through the Headless 360 server, which the owner adds as a custom connector. That server exposes four tools: `discover`, `describe`, `dispatch_readonly` for reads, and `dispatch` for the one write the owner approved. No delete operation exists, and the skill's Salesforce reference file adds that "the skill never wanted one."

The same absence cuts the other way. If she later wants a duplicate contact removed, the skill's Salesforce path has no operation that can do it for her.